**Q: Before I pick a model, which Claude model IDs can use the web fetch tool? Does Haiku count?**

Two Haiku models are supported. The full list for web fetch is:

* Fable: `claude-fable-5-2`, `claude-fable-5-1`, `claude-fable-5`
* Mythos: `claude-mythos-5-2`, `claude-mythos-5-1`, `claude-mythos-5`, `claude-mythos-preview`
* Opus: `claude-opus-5-6`, `claude-opus-5-5`, `claude-opus-5`, `claude-opus-4-8`, `claude-opus-4-7`, `claude-opus-4-6`, `claude-opus-4-5-20251101`
* Sonnet: `claude-sonnet-5-6`, `claude-sonnet-5-5`, `claude-sonnet-5`, `claude-sonnet-4-6`
* Haiku: `claude-haiku-5-5`, `claude-haiku-4-5-20251001`

Supporting the tool is not the same as supporting dynamic filtering, where Claude runs code to trim fetched content before it enters context. That capability is available with Claude 4.6 and later models and Claude Mythos Preview.